While building a language-tutoring service in Ruby, a developer needs to send a body field, a query value and a header that aren't among the documented arguments of `messages.create`. Rewriting the call with raw HTTP looks like the only way.

The Anthropic Ruby SDK accepts undocumented or extra parameters on any endpoint. They go under `request_options:`, as `extra_query` for the query string, `extra_body` for the request body and `extra_headers` for headers. A response property that isn't documented is read with brackets.

```ruby
anthropic = Anthropic::Client.new
value = "example"
message = anthropic.messages.create(
  max_tokens: 1024,
  messages: [{role: "user", content: "Hello, Claude"}],
  model: :"claude-opus-5-6",
  request_options: {
    extra_query: {my_query_parameter: value},
    extra_body: {my_body_parameter: value},
    extra_headers: {"my-header": value}
  }
)

puts(message[:my_undocumented_property])
```

The names here are placeholders. These options override documented parameters of the same name, so only trusted data belongs in them.